**`/model` in Claude Code 2.1.117**

`/model` is the Claude Code command for choosing the active model. Version 2.1.117 improved it so that a selection persists across restarts, even when the project pins a different model. The same release also changed the startup header, which began to show when the active model comes from a project pin or from a managed-settings pin.